**Q: Who makes the "Search Console Skills" plugin I saw in the Claude marketplace? Is it one of Anthropic's own?**

It isn't made by Anthropic. The plugin's full listing name is Search Console Skills - Automations.app, and its maker is Automations.app. The Claude marketplace files it under two categories, Marketing and Websites. Its developer tier is Verified. In the marketplace, that tier marks plugins that come from developers whose identity Anthropic has verified, so the label is a statement about the identity of the developer, in this case Automations.app.